**So during setup the Small Business plugin tells me which accounting or CRM product to use for my problem?**

It does not. The `smb-onboard` checklist in Anthropic's Small Business plugin contains a connector priority matrix, a table that maps the owner's stated primary headache to two categories of tool to link first, plus a prove-value recipe, the first real run that shows the plugin working. The matrix deals in categories such as accounting ledger, CRM or mail. Under its `shared/connector-neutrality.md` file, the plugin never recommends a vendor inside a category. Claude asks what the owner already uses and connects that.